# Worked example: an MCP server with a bearer token in Claude Tag

Priya administers Claude Tag, and her team hosts a remote MCP server that accepts a bearer token in a request header. That matches **Fixed headers**, the option where Claude sends a key or token with its requests and nobody signs in.

She first considers reach. The server's host isn't on the **Claude's connectors** tab yet, so adding it from that tab will turn it on in every workspace and channel. Priya wants that. For a smaller audience she would have added it to a new bundle or connected it for a single workspace or channel.

After she clicks **Add** on that tab, she finds that the server isn't in the list. She selects **Custom connector** and sets **Credential type** to **MCP Connector**. The picker doesn't offer the server either, so she selects **Add custom connector…**, types the server's URL, and clicks **Verify connector**, which also places the server on the organization's **Connectors** page. Had **Register anyway** appeared, she would have rechecked the URL before clicking it.

Next she selects **Fixed headers** and fills in three fields, using a token issued to an account made for Claude:

| Field | Value |
| :- | :- |
| Header name | `Authorization` |
| Prefix | `Bearer` |
| Last field | The token itself |

She clicks **Connect**. If Claude had detected that the server needs no sign-in, the tab would have been labeled **No sign-in**, and she would have entered the same header under **Additional headers (optional)**.

Priya notes the token's expiry date, because a fixed-header key or token that expires has to be replaced by her.